Fatima runs a build-automation agent whose shell commands execute with Claude Code's sandboxing turned on. After she edited her sandbox settings, attaching a new plugin folder to the live session began to fail.

She uses the `addPlugins` option of `reloadPlugins()` in the TypeScript Agent SDK, available with Agent SDK v0.3.301 or later and Claude Code v2.1.301 or later. With sandboxing on, adding folders makes Claude Code rebuild the sandbox configuration so that sandboxed shell commands can't write to them. If that rebuild fails, the call rejects with:

```
the sandbox could not be rebuilt to keep shell commands out of this folder
```

Her next step is to check that her sandbox settings still form a valid configuration. The session keeps its existing plugins in the meantime. None of the new folders were added, so her retry has to list them in `addPlugins` again.